An accounting firm's office manager reports that invoice approvals have stopped working for her whole team two days before month-end close. The rest of the application loads normally, but she has found no way around the failure. The support agent must decide how urgent it is.

The ticket-triage skill in Anthropic's customer-support plugin places this at P2 (High) on its P1–P4 scale. P2 covers a major feature broken, a significant workflow blocked, many users affected and no workaround. The indicators are a broken core workflow while the product stays partially usable, multiple users or a key account impacted, time-sensitive work blocked, and no reasonable workaround.

For P2, the skill's SLA expectation (its service timing target) is a response within 4 hours, active investigation the same day, and updates every 4 hours.